**How to prepare for the ip-legal plugin's cold-start interview**

The cold-start-interview skill of the ip-legal plugin (repository anthropics/claude-for-legal) builds a practice profile from your answers. These steps cover Parts 2 to 4.

1. **List your jurisdictions.** Note whether your marks are registered with the USPTO (US), EUIPO (EU) or UKIPO (UK), in Madrid member states, through national filings elsewhere, or are common-law only. Note patents granted in the US, at the EPO, in PCT national phase countries or in particular jurisdictions such as Germany, Japan or China. Be ready to say whether you enforce at US federal or state level, outside the US, through watch services or only reactively.

2. **Gather documents.** Part 3, "Practice documents" (1-2 minutes), precedes the enforcement and approval questions. It accepts pasted contents, file paths or Drive links for any of six items you have: a portfolio list, brand guidelines, a cease-and-desist (C&D) template, an enforcement playbook, an open source (OSS) policy, and the IP clauses of a standard in-licensing, out-licensing or assignment template. These feed /cd, /takedown, /oss, /portfolio and /clause, which then reuse your templates, triggers and portfolio data instead of generic forms.

3. **Put your triggers into words.** You will be asked when you send a C&D, in your own words; who gets a soft letter first, such as individuals, small commercial users or sympathetic counterparties; and when you just file, for instance against repeat infringers, against counterparties known to be willing to fight, or when the clock is running.

4. **Name approvers.** One batch of questions asks who signs off on an ordinary DMCA takedown (often delegated to counsel or brand protection), a soft letter, a C&D and filing suit (the GC, CEO or a business sponsor, for example). The answers feed /cd and /takedown and fill the template's approval table in `## Enforcement posture`.